Hannah writes technical manuals on a Windows PC and has had the Claude Desktop app installed for a long time. She adds Claude Code to help edit her repository of Markdown files. When she types `claude` in her terminal, a chat window pops up, and the command-line tool never starts.

The likely cause is her older version of Claude Desktop. Older releases may register a `Claude.exe` in the `WindowsApps` directory. PATH is the list of folders that Windows searches for commands, and that `Claude.exe` takes PATH priority over the Claude Code CLI. As a result, the name `claude` resolves to the Desktop app.

The fix is on the Desktop side: Hannah updates Claude Desktop to the latest version, which resolves the conflict so that `claude` runs the Claude Code CLI.